The **Name** of a Linked billing (beta) OAuth app in the Claude Console is what customers read when they approve the app. It should begin with the product's own name, as "Example Analytics for Claude" does. Two restrictions apply. The name can't start with "Claude", "Anthropic", or a look-alike of them, and it can't place the word "official" next to either "Claude" or "Anthropic".